**Q: I want Claude to debug my function using a library's docs, and both contain code. How do I show which is which?**

Give each its own pair of XML tags, which are labels that mark where a block starts and ends:

```
<my_code>
from datavortex import Pipeline, DataSource

def process_data(input_file, output_file):
    pipeline = Pipeline()
    source = DataSource.from_csv(input_file)
</my_code>

<docs>
# Creating a data source from data vortex
csv_source = DataSource.from_csv("data.csv")
</docs>
```

Pasted together without tags, these two Python snippets leave it unclear which is the buggy code and which is the reference. With `<my_code>` and `<docs>` in place, Claude can easily distinguish the code that needs debugging from the documentation that should guide the debugging.